An auditor wants to point a colleague at one service's rules in Wyoming Medicaid policy, but the state's portal offers no separate file for that service. The fraud-detection skill in Anthropic's anthropics/healthcare repository describes this layout in `STATES.md`, its checklist for scraping state Medicaid policy.

Wyoming's fiscal-agent portal, run by Acentra, publishes three monolithic PDFs organized by claim type: CMS-1500, Institutional and Dental. Per-service policy is therefore addressed through a chapter anchor on the large file's URL:

```
#page=
```

The filenames are versioned quarterly, so the auditor should note which quarter's file the link uses. The index is https://www.wyomingmedicaid.com/portal/Provider-Manuals-and-Bulletins, where curl returns 200 with no login. Pharmacy is carved to a pharmacy benefit manager (PBM), and waivers for home and community-based services (HCBS) are on health.wyo.gov.